**Who is IG Group, and what does it actually do with Claude?**

IG Group is a company that Anthropic's Claude Enterprise case study describes as a global leader in online trading and financial services. It uses Claude for Work to streamline internal processes across its teams and departments. The emphasis in the case study is on employees: IG Group gave its staff access to Claude's capabilities, and Anthropic reports that this raised productivity, shortened time-to-market and produced significant cost savings. The departments that the case study covers include HR, marketing, analytics and technical teams.